On her MacBook, a developer at a pet-insurance quote widget company runs the hashing line from a storage template and finds that `sha256sum` is missing.

She is computing `RoleDigest`, the 20 characters (digits and a to f) that make the role names of an Enterprise Frontier Safeguards (EFS) Amazon S3 stack on Claude Platform its own. The bash or zsh command is:

```
printf %s 'anthropic-efs:<OrganizationId>:<UserProfileId>/<BucketName>' |
  sha256sum | cut -c1-20
```

On a Mac without `sha256sum`, `shasum -a 256` takes its place. When the bucket is for one customer and so has a `UserProfileId`, the digest must come from this command. Without a user profile ID, she leaves out `<UserProfileId>` and the colon before it, or takes the value from the Claude Console.

Each digest belongs to one organization id, user profile ID and bucket name. With any other value, Anthropic cannot find the roles.